**`/radio` availability in Claude Code**

`/radio` became available in more environments with Claude Code 2.1.251, released on August 28, 2026. The platforms named in the change were Bedrock, Vertex AI, Foundry, and Claude Platform on AWS. The release also made the command available when telemetry is disabled.

```
/radio
```